**Q: Is there some way to keep an eye on how much context I have left, and what a Claude Code session is costing, without asking each time?**

Set up a custom status line. In Claude Code, run:

```
/statusline
```

The command generates a custom status line based on your `.bashrc` or `.zshrc`, the shell configuration files for Bash and Zsh. The line can show the model, the directory, the remaining context, the cost, or anything else that you want displayed. For your case, have it show remaining context and cost, and add the model and directory if you move between several projects.